A non-administrator who paused an agent on a self-hosted Claude Managed Agents server may later be unable to unpause it. If an administrator paused the same agent afterward, the pause now belongs to that administrator, and the built-in roles reserve lifting such a pause for administrators. A request made with the server API key has the same effect, since the server treats that key as an administrator.